Updating every model ID retired on July 21, 2025 to `claude-opus-4-8` would match Anthropic's recommendation for only two of the three. That Opus model is the listed successor to Claude 2 (`claude-2.0`) and Claude 2.1 (`claude-2.1`). The third model in the January 21, 2025 deprecation notice stays within the Sonnet line and moves to `claude-sonnet-5-5`. In Claude API code, that third model appears as `claude-3-sonnet-20240229`, the ID of Claude Sonnet 3.